**Anthropic Ruby SDK 2.17.0**

Version 2.17.0 of the Anthropic Ruby SDK (anthropic-sdk-ruby) was released on 2026-12-03 with two API features. The first was an analytics list of projects in the new projects experience, and it was added as a beta feature. The second was a new error code, `organization_url_fetch_disabled`.